A plugin in Claude Tag is a packaged set of skills, which are reusable instructions for working with a specific tool or following a specific process. Add a plugin wherever its connector applies, so the credential that the connector gives Claude arrives with directions for using it. With Datadog, for example, the API key makes the API reachable, while the Datadog plugin tells Claude which endpoints answer which questions.